**Decision guide: will this Claude Code plugin change apply now, or wait?**

Some plugin changes in Claude Code can make the next request re-read the whole conversation, because they alter the cached start of the request (the prefix that prompt caching matches). How the change reaches the session decides whether Claude Code applies it or holds it.

| Route | Version needed | What happens |
| - | - | - |
| Editing in the `/plugin` menu | | Closing the menu runs `/reload-plugins`. If a full re-read would result, a warning appears and the reload isn't applied. |
| Installing from the `/plugin` interface | | Claude Code can activate the plugin during the install, and the install summary reports whether it did. |
| A plugin with a `command` source | | Claude Code can reload the plugin itself. |
| Moving the session with `/cd` | v2.1.246 or later | Plugins enabled by the new directory's settings are applied, except ones that need an install. |
| Adding or removing a plugin in a folder passed with `--plugin-dir` | v2.1.265 or later, interactive sessions | The change applies right away unless it would trigger a full re-read. |

Two routes have a safeguard. A menu change that hits the warning stays unapplied until you accept the cost:

```
/reload-plugins --force
```

A `--plugin-dir` change that would cause a full re-read is held, and a notice tells you to run `/reload-plugins`.

The `/cd` route has no such pause. Its plugin change is part of the move, so the full re-read warning that stops a `/reload-plugins` doesn't appear.

When a change does carry a cache cost, you pay it on the first turn after the change applies.